**What can an app installed from a Claude artifact do on my computer, and will it ask first?**

It has to ask. In the Install as app beta, you answer each request with "Allow" or "Don't allow." There are five permissions:

- **Notifications:** show them while you use other apps.
- **Keyboard shortcuts:** respond to key combinations while you use other apps.
- **Float over other windows:** draw above other windows and read where the mouse cursor is on your screens.
- **Menu bar item (macOS) or system tray icon (Windows):** show an item there while the app is open.
- **Full access to this computer:** run programs and read, change, or delete your files without asking each time.

The request shows a warning when the app comes from outside your organization or Claude can't tell who made it.